**Q: Does Claude Desktop keep memory in ordinary chats outside projects on a third-party (3P) deployment? And how do we shut it off?**

Claude Desktop v20.3155.1 (2026-12-24) added memory to chats outside projects in 3P deployments, including chats that were begun earlier. Claude for Government was the exception and did not get it.

A person has two controls: turn memory off in Settings, or turn it off for a new chat in that chat's + menu. An administrator can turn memory outside Code off for everyone in either of two ways. One is the Memory switch in Setup, which was new in that release. The other is to add this entry to `disabledBuiltinTools`:

```
mcp__memory
```

Both administrator options cover memory outside Code.